**`curl` and the AWS CLI as a federation test**

`aws sts get-web-identity-token` followed by `curl` exercises Claude API Workload Identity Federation on the STS path with no Anthropic SDK involved. Both commands run inside the workload:

```bash
JWT=$(aws sts get-web-identity-token --region us-east-1 \
  --audience "https://api.anthropic.com" --signing-algorithm RS256 \
  --duration-seconds 300 --query WebIdentityToken --output text)

curl -sS https://api.anthropic.com/v1/oauth/token \
  -H "content-type: application/json" \
  -d @- <<JSON
{
  "grant_type": "urn:ietf:params:oauth:grant-type:jwt-bearer",
  "assertion": "$JWT",
  "federation_rule_id": "fdrl_...",
  "organization_id": "00000000-0000-0000-0000-000000000000",
  "service_account_id": "svac_...",
  "workspace_id": "wrkspc_..."
}
JSON
```

The first command stores the AWS-signed token in `JWT`, and the second submits it as the `assertion`.